**Between verified results and the next edit**

Once the rows in `vN/results.jsonl` add up and `vN/summary.json` is confirmed, a `/claude-api hillclimb` round still has a step left before a new change to the Claude-powered app is chosen. The report has to be brought up to date with the round just completed, so that the user receives a score along with a path to open. The report builder handles this, running as either the full version or the lite version, and its output is `report.html`.